Porting an MCP (Model Context Protocol) server from the early events design sketch to the accepted extension involves three differences. Error code numbers changed, results carry the `resultType` field required by revision `2026-07-28`, and support is advertised through the `extensions` entry in capability negotiation. Methods and payloads are otherwise as the sketch had them. The key being replaced is the top-level `events` capability, which prototypes advertised and at least one deployed client reads, but which SEP-3415, the Events extension (created 2026-10-05), does not include.